How complete is a spreadsheet of Claude's GitHub access that was built by copying each Claude Tag Bundle's listed repositories? It can understate the access. A Bundle, attached in Slack to let Claude work with repositories, may hold access that never shows up among its entries; a personal account's repositories are one such case. The entries come from `repositories` (write access) and `read_only_repositories` (read-only) in the Claude Tag API, a beta offered to Claude Enterprise organizations only, and an audit can't rest on those two fields alone.